**Handover note: the dormant reporting scripts and the `anthropic` Python SDK 1.x**

Sam,

You are inheriting scripts that call `client.completions.create()`, the Text Completions endpoint, with `model="claude-2.1"`. They return 404 today, and installing SDK 1.x will not cure that. The `claude-2.x` and `claude-instant-*` models are retired, so the 404 comes back whichever SDK version sends the request. SDK 1.x also removes Text Completions, so each call has to be ported to `client.messages.create()`.

For the model, the rule is short. One that is still served stays as it is. A retired one can become `claude-opus-5-6`, which gets the code running; please state that swap prominently in your write-up. Running is not the same as validated: these prompts date from the completions era, so audit them and check their output against the new model.

Some scripts pass `temperature`. Settle the model before the setting, because for a call pinned to a model its platform has retired, the replacement decides whether the setting can survive. For anything on Amazon Bedrock or Google Cloud Vertex AI, check that platform's own retirement schedule. Older Claude models still served there accept `temperature`, `top_p` and `top_k`, although API version `2026-10-21` rejects them on every model.

Expect to delete most of these arguments. Keep one only where all of the following hold:

- the script will go on sending API version `2023-06-01`;
- its pinned model accepts the parameter;
- the script visibly relies on it, for instance through a documented determinism requirement or a temperature A/B test.

List any call that keeps a setting.